The OAuth `resource` parameter is sent by default when Claude Desktop on 3P signs in to a remote MCP server from `managedMcpServers`. Its value is the URL that the server publishes, and sending it ties the resulting token to that server. Entra ID refuses the parameter with error `AADSTS9010010` when that URL is not an Application ID URI in the organization's tenant.